A pull request to Anthropic's Ruby SDK should state what needs documenting, because user documentation is kept outside the repository apart from one file. Inside the repo, a new helper meant for users is usually accompanied by two things: an example, and a written section, with a current public model id as in neighbouring examples. The file in anthropic-sdk-ruby that holds those sections is `helpers.md`.